# Questions and Answers on the Confluence Cloud v2 API

These answers reflect the confluence-api skill in Anthropic's claude-tag-plugins repository.

**How many pages can one list call return?**
The `limit` on `GET /api/v2/pages` has a maximum of 250, and the endpoint also takes a `cursor`. Its `sort` accepts `id`, `created-date`, `modified-date` or `title`, with a `-` prefix for descending order.

**Is a deleted page gone for good?**
A plain `DELETE /api/v2/pages/{id}` only moves it to the trash. Permanent removal uses the boolean `purge` and requires admin, and the boolean `draft` deletes a draft. The page list's `status` filter accepts `current`, `archived`, `deleted` and `trashed`.

**Why are whiteboards missing from a page's children?**
The deprecated `/children` endpoint returns child pages only. `GET /api/v2/pages/{id}/direct-children` is the one to use, and it covers every type, including whiteboards, databases and folders.

**Which body format suits reading?**
The skill's reference calls `view` best for reading. It is rendered HTML with macros expanded and relative URLs, whereas `export_view` has absolute URLs. Also read-only are `anonymous_export_view`, `styled_view` and `editor`, the last being an internal format that the reference says to avoid.

**Can content move between Confluence and Jira?**
It can round-trip in ADF (`atlas_doc_format`), which uses the node types of Jira descriptions, such as `doc`, `paragraph`, `heading`, `bulletList`, `codeBlock`, `table` and `panel`.

**How do the two space label paths differ?**
Under `/api/v2/spaces/{id}/`, `labels` gives the space labels and `content/labels` gives labels used on content in the space. Neighboring paths are `properties` (arbitrary JSON, GET/POST), `operations` and `permissions`. New spaces come from `POST /api/v2/spaces`, whose description representation is `plain` or `view`.